# How to check a `/pre-meeting` prep document against the skill's rules

The `/pre-meeting` skill, part of Anthropic's Claude for Financial Advisors plugin for Claude Cowork, writes a prep document that an advisor reads before a client review meeting. These steps compare a finished document with four of the skill's instructions.

1. **Look for underperformance near the top.** The skill tells Claude to put portfolio underperformance first and not to bury it. Check that weak results lead the discussion of performance.

2. **Search for Claude speaking in the first person.** Claude should never appear as "I", "me" or "my" anywhere in the file, talking points included. The document is written in the advisor's voice or in no voice, because other people may read it without the conversation and the advisor may screen-share parts of it.

3. **Check for milestones.** Claude is instructed to watch the client data for milestone triggers, so see whether any that apply to the household were picked up.

4. **Confirm the file is limited to this meeting.** All client data is to be treated as confidential, and the document should hold only what the meeting being prepared requires.

5. **Decide whether the client will see any of it.** The skill has Claude flag compliance-sensitive content. Where the document or an excerpt will be shared with the client, Claude is to recommend first passing the client-facing excerpts through the plugin's `/compliance` skill. The `/pre-meeting` skill sends nothing to the client itself; sharing is the advisor's decision, made through their normal workflow.